**Q: When is it worth removing thinking from Claude API requests for speed?**

It fits two different waits. In the first, thinking accounts for most of the output. Turning thinking off entirely is the steepest capability trade available there, with lower effort as the milder step, and you should check both the typical wait and the slow tail. In the second, the complaint is silence before anything visible appears. Having no thinking up front is one lever for that, next to streaming, the thinking display, a status line or a spoken holding phrase.

Work out which wait your users are describing, then confirm on your eval that quality held before keeping the change.